Relative buckets are the fallback for sizing expected Claude API savings when Anthropic's current measured figures cannot be retrieved. Cost levers such as prompt caching or batch processing are then described by size in relation to one another, with no numbers attached. A remembered figure may appear only if no better option exists and the project owner still wants a number, and it then carries the label "unverified - from memory" in every place it is shown.